A data engineer has several MCP servers connected to Claude Code and works through a vendor's LLM gateway. Her requests succeed, but the gateway's owner keeps seeing a rejected request followed by a slimmer copy, and asks whether she changed anything.

She didn't. On v2.1.305 or later, Claude Code resends a request without its tool search parts, the `defer_loading` fields and `tool_reference` blocks, after a `400` or `422` that names tool search or whose cause Claude Code doesn't recognize. When that retry succeeds, later requests in the conversation omit those parts too.

Her work continues with no change on the gateway, and her MCP tools load upfront. The owner should expect the pattern to recur: when Claude Code tries tool search again, the gateway can see another rejected request followed by its retry.